Feeding text from a plugin's settings file back to Claude takes a JSON object with `"decision": "block"` and the text under `"reason"`. One way splices the shell variable into a string:

```bash
echo '{"decision": "block", "reason": "'"$PROMPT"'"}' | jq .
```

With user content, passing the variable to jq as an argument is safer:

```bash
jq -n --arg prompt "$PROMPT" '{
  "decision": "block",
  "reason": $prompt
}'
```

In both, `PROMPT` is the markdown body of a `.claude/plugin-name.local.md` file. The advice to prefer the second form is from the parsing reference of plugin-dev's plugin-settings skill.